Adspirer Search Ads is a Claude plugin whose marketplace listing says it manages three elements of a campaign: bids, budgets and responsive search ad copy. The listing states that this management extends across Search, Shopping and Performance Max campaigns. Adspirer makes the plugin, which runs Google Ads and Microsoft Advertising search campaigns from Claude.